A new base URL, different model IDs, another SDK client and package, and changed request headers are part of the work when a Claude integration leaves Amazon Bedrock. Signing context, API format, streaming format and region availability are also on the checklist, with the exact differences depending on which Bedrock integration you started from. SigV4 signing remains supported at the destination, Claude Platform on AWS.